**Worked example: a buy-side deal in the corporate-legal plugin**

An in-house M&A counsel is using the Corporate Counsel Plugin (`corporate-legal`) from Anthropic's Claude for Legal repository on an acquisition in which her company is the buyer.

**Opening the deal.** She runs per-deal setup, which is available for the M&A module only:

```
/corporate-legal:cold-start-interview --new-deal
```

Her practice profile, the configuration file that the plugin keeps for her, captures that this deal is buy-side. The skills adjust their posture accordingly. The module supports sell-side deals in the same way.

**Running diligence.** She points issue extraction at a folder of documents from the virtual data room (VDR):

```
/corporate-legal:diligence-issue-extraction [folder]
```

Extraction applies materiality thresholds. Her threshold calls for only the top N by value, so the skill does not read every document, and she reads the resulting issues with that limit in mind.

**Tracking the closing.** The closing checklist takes its starting contents from the purchase agreement. Later, diligence surfaces a consent that is required, and the checklist updates itself to include it.

```
/corporate-legal:closing-checklist
```

**Between sessions.** New documents keep arriving in the VDR. The M&A module's dataroom-watcher agent watches for these uploads, weekly by default. Uploads that match high-priority categories are flagged, and the agent also runs closing checklist status.

The issues and the checklist are drafts for attorney review. She reviews, verifies and decides.